A consultant maintains a web app that lets her client's staff drop into other companies' video meetings without signing in. Those joins now fail with `4012`, and after she adds a token, some fail with `4013`.

The Zoom plugin for Claude, in Anthropic's knowledge-work-plugins repository, explains why in its Zoom Meeting SDK for Web error-code reference: starting March 2, 2026, anonymous joins to external meetings are blocked, and a valid OBF or ZAK token must be provided.

Code `4012` NOT_ALLOW_ANONYMOUS_JOIN means an anonymous join is not allowed. She can generate an OBF token via the Zoom API or get the user's ZAK token via `/users/me/zak`, then pass it in the `obfToken` or `zak` join parameter.

Code `4013` USER_LEVEL_TOKEN_NOT_HAVE_HOST_ZAK_OBF means the OBF/ZAK token is invalid or missing. She should verify that it is not expired or malformed, and regenerate it if expired.